**When an ELA anchor text is named and when it is reproduced**

Copyrighted texts and texts that the teacher supplies stay out of the files that Anthropic's `k12-lesson-plan-creation` skill produces. The lesson plan points to such a text in two places, Materials and the phase where it is used, giving its title, its author and where it lives. An anchor text that is reproduced is handled differently: it is stored in `lesson.json` under a dedicated key with the shape below, and the skill's example name for that key is `shared.passage`.

```
{type: "source_card", title, author, excerpt}
```